# Design note: putting environment checks in a skill script

**Problem.** Our setup skill for Claude Code, an Agent Skill, has to confirm that a developer's environment is ready and then convert a configuration file in the same way every time. We could describe both jobs in prose inside SKILL.md or ship them as scripts in the skill directory.

**Cost of prose.** A skill shares Claude's context window with the conversation, and activating it loads all of SKILL.md into that window. Each extra page of procedure takes space whenever the skill is used, and one very large file, say 2,000 lines, is hard to maintain.

**Cost of scripts.** A script in the skill directory can run without its contents being loaded into context. Tokens are spent only on what it outputs.

**Fit.** Scripts are particularly useful for three kinds of work: environment validation, data transformations that need to be consistent, and operations that are more reliable as tested code than as generated code. Our readiness check is the first kind and the conversion is the second.

**Decision.** Both jobs become scripts. The key instruction in SKILL.md tells Claude to execute them:

```markdown
Run scripts/check-env.sh and report its output. Do not read the script.
Run scripts/convert-config.sh to convert the configuration. Do not read it.
```

**Permissions.** It is tempting to add `Bash` to the optional `allowed-tools` frontmatter field, which pre-approves tools so Claude can use them without a prompt for the rest of the turn that invoked the skill. `Bash` by itself, however, pre-approves shell commands in general. That is appropriate only for skills we trust. The alternative is a narrower pattern, in the style of `Bash(git status *)`.